**Agent shows `paused` on our self-hosted Claude Managed Agents server. Is the memory store safe from further writes now?**

Not yet. The worker's token can go on writing to memory stores for as long as an hour, and reaching `paused` doesn't close that window. The status describes what the server has recorded about the agent's own sessions, and memory store writes are one kind of work that can continue past it.

Take two actions. Carry out every step of the procedure for stopping the sandbox, without skipping any. Then audit the memory changes to see what was written to the store.